A bakery owner wants a new emblem for the shop and a set of promotional flyers, and hopes to get both from one AI tool.

Claude Design suits the flyers better than the emblem. It has no image model and isn't built for image generation, which makes it a poor fit for logo design. Nate Parrott, the Anthropic product designer who built it, notes that this "hasn't stopped people from trying." His recommendation is to bring in the logo and assets one already has, so the owner would supply the bakery's existing logo and ask for flyers that use it. Parrott says the rest of the product works the same way: Claude creates options and starting points so that nobody has to stare at a blank canvas. The person then chooses what is good, either a single version or a combination of several.